**Q: Is this a bug? In my TypeScript Claude Agent SDK app, `message.message.usage.output_tokens` on assistant messages doesn't match how much Claude wrote, and several messages in a row show the identical number.**

It isn't a bug. That per-step value is a placeholder. Claude Code builds each assistant message from the usage the API reported when the response began, at the `message_start` event, before the response had been generated. A single API response can produce several assistant messages, and each carries the same placeholder, which explains the repeats.

The same holds for `message.usage` on assistant messages in the Python SDK. Input and cache token counts on assistant messages are accurate once you count each message ID only once, but output tokens should be read from the result message instead.